**A letter to the product team about Claude traces**

Hi all,

You asked whether the tracing data from our Claude-powered assistant has to live in an infrastructure tool. It does not. The Claude API and the Anthropic SDK emit OpenTelemetry (OTel) traces, which are step-by-step records of requests, and those traces can be linked to the user or feature that sent each request.

The test for a destination is simple. The platform has to accept OTLP, which stands for OpenTelemetry Protocol. Anthropic's partners are examples of platforms that pass that test, and other OTLP platforms qualify too.

Two partners should interest you. Mixpanel takes Claude OTel traces and ties them to our users, which matches your question about who is hitting slow responses. PostHog, an all-in-one platform for building successful products, is also a partner that accepts these traces.

For completeness, all 19 partners in alphabetical order are Amazon CloudWatch Omni, Arize AI, Braintrust, Databricks, Datadog, Dynatrace, Elastic, Grafana Cloud, Honeycomb, Langfuse, LangSmith, Mixpanel, New Relic, PostHog, Pydantic Logfire, Raindrop, Sentry, Snowflake and Splunk.

One expectation to set before we pick: each destination and each SDK client has a content mode, and the default is Metadata only. In that mode, spans carry identifiers, timing, status and token counts, but not model prompts or responses. Reading whole conversations requires Full content mode, and the receiving platform then stores that text under its own access and retention settings.

Tell me which of the two you would like to trial first.